Being asked about the same host on each connection was how Claude Code's sandbox behaved before release 2.1.191. From that release, answering "Yes" once is enough, because the allowed host is remembered. The memory lasts for the remainder of the session. This improvement was made to the sandbox network permission dialog.